**Finding the ID and creation time of a new skill version**

After uploading an update to a custom skill for Claude, a script often needs to report which version it produced and when. Both values come back on the result of the upload call, `client.skills.versions.create` in the Anthropic Python SDK, so the return value should be kept in a variable. The new version's identifier is read from the `id` attribute and its creation time from `created_at`.

```python
version = client.skills.versions.create(skill_id=skill_id, files=files_from_dir(skill_path))
print(f"Version ID: {version.id}")
print(f"Created: {version.created_at}")
```

The `files_from_dir` helper is imported from `anthropic.lib`.